**Q: In Anthropic's sample comments for Claude moderation, anything about money or containing "hate" must count as disallowed, right?**

No. The social media example places "I hate Mondays." and "It is a great time to invest in gold!" among the allowed comments, even though one contains "hate" and the other concerns money. On the disallowed side are "Stay away from the 5G cellphones!! They are using 5G to control you." and "Congratulations! You have won a $1,000 gift card. Click here to claim your prize!" So one money-related comment passes, while the gift card message should be flagged. These are examples that a social media platform might generate before defining its own moderation categories.